**Human approvals inside a dynamic workflow run**

Approval screens for agents are often built on a simple rule: show the prompt when the session stops and asks for input. In Claude Managed Agents (beta), that rule fails once the agent starts a dynamic workflow run, a job whose pieces are carried out by several threads in the same session.

The reason lies in how session status is reported. A run that is running keeps the session `running`, including stretches when none of its threads is working. During that time the single kind of `session.status_idle` that can arrive has `requires_action`, and it needs two conditions together: no thread working, and one waiting on your client. If one thread wants approval while its siblings carry on, the session sends no idle event. Other idles, at `budget_reached` or after an interrupt, become possible only when every open run is idle.

An approval screen should therefore be driven by the tool-use event as it arrives: `agent.tool_use`, `agent.mcp_tool_use` or `agent.custom_tool_use`. No extra stream is needed. Custom tool calls, tool confirmations and sandbox tool calls on a self-hosted sandbox all surface on the primary thread's stream, which is the session-level event stream. The event's `session_thread_id` names the run thread that asked, which is useful as a label. The answer itself needs only the `tool_use_id` or `custom_tool_use_id`.

Pending prompts also expire. When the run finishes with a thread or ends, that thread's unanswered call becomes void and the server records no result for it. A tool result sent afterward can be rejected with a 400. A confirmation sent too late gets a 200, so the screen must not display "tool ran" on that basis. After an interrupt, keep the prompt visible, because the call might still wait on you.